**Q: We already have pages of technical specs and research data on our device. I've heard the clinical-trial-protocol-skill can take all that at the start and use it later on. True?**

That's true. The clinical-trial-protocol-skill in Anthropic's anthropics/healthcare repository lets users provide substantial documentation, technical specifications or research data when initializing the intervention, which is Step 0. The skill preserves what you supply in `intervention_metadata.json`, a file in its `waypoints/` directory, under the `initial_context` field. Later steps reference this context for more informed protocol development. The skill's instructions call the feature "Rich Initial Context Support".